**Final quiz in a Claude Academy course: what a failed attempt means**

The final quiz of a Claude Academy course can be retaken on its own. Failing it doesn't send the learner back through the whole course. Academy keeps lesson progress intact, and quizzes that were passed earlier remain passed. The only thing left to redo on the way to the course's completion badge is the quiz that was missed.